Giving Claude control of a desktop carries risks of a different kind from those of a chat interface or ordinary API features, and interaction with the internet raises them further. In addition, the feature is in beta, and the Beta API behind the reference code may change. Both warnings come from Anthropic's README for the Computer Use Demo, located in the `computer-use-demo` folder of anthropics/claude-quickstarts.